Rafael automates invoice exports with Claude Code in a script. The accounting tool sometimes pauses to ask which fiscal year to use, nobody is there to reply, and the call times out.

The pause is elicitation: an MCP server (the program supplying the tool) asks for input during a tool call. In non-interactive mode, the call's time limit can run out before an answer comes. There are several fixes:

- Set up an `Elicitation` hook that answers the server's requests, which suits Rafael's unattended script.
- In a TypeScript Agent SDK application, make the `onElicitation` callback return its answer before the limit runs out.
- Run the task in an interactive Claude Code session instead and answer the server's dialog personally.

A longer `timeout`, in milliseconds, in the server's configuration entry also gives an answer more time.